**Q: How do I get Claude into our private channel? It isn't on the member list.**

With Claude Tag, invite Claude from inside the private channel by running this command there:

```
/invite @Claude
```

The step is needed only if Claude is not already a member. Once Claude is in, the channel's members can use it for the same work as in a public channel, including threads, the channel's history and its connected tools. The channel's boundary holds for Claude: only members can have it read or act there, and its replies are visible only to them. Before running a sensitive task, ask `@Claude what can you access from this channel?` to check what it can reach.